**The worker's check on a memory store's path**

The worker of a Claude Managed Agents self-hosted sandbox (beta) creates each memory store's directory itself, at a path such as `/mnt/memory/user-preferences`. When it claims a work item and finds anything already present at that path, it fails the work item. A read-only volume mounted there trips this check, since the mount puts a directory at the path. Prepare only the parent, `/mnt/memory`, and leave the store directories to the worker.